**When does a Java app need to send `anthropic-workspace-id`?**

It needs that header when its API key is a personal key or a service account key scoped to the organization. With such a key, set the workspace ID in the `anthropic-workspace-id` request header on calls to the Claude API.

The condition has two parts, so check both the key's type (personal or service account) and its scope (the organization). The Anthropic Java SDK has a per-request option for selecting the workspace, described under "Select a workspace" on the Developer API keys page. The key itself is still supplied in the usual ways, such as the `ANTHROPIC_API_KEY` environment variable or the `apiKey()` builder method.